**Sonnet 4.6 to Sonnet 5: will our thinking config survive?**

*We send `thinking: { type: "enabled", budget_tokens: 8000 }` from Ruby to Sonnet 4.6. A colleague says it's "only deprecated," so upgrading is safe.*

Your colleague is right about Sonnet 4.6 and wrong about the upgrade. In the Claude API, `budget_tokens`, the token budget for thinking, is deprecated on Opus 4.6 and Sonnet 4.6. It is removed on Sonnet 5 and later, on Opus 4.7 and later, and on Fable / Mythos 5, 5.1 and 5.2. Sending it to any model in the removed group gets a 400.

Change the parameter before you change the model:

```ruby
thinking: { type: "adaptive" }
```

Adaptive thinking is already the mode to use on Sonnet 4.6, so you can make that edit now.